**Writing an organization-wide MCP server list**

Anyone who has written a project `.mcp.json` for Claude Code already knows how to describe an organization's fixed servers. Named entries sit inside a top-level `mcpServers` object. In the example, the `stdio` entry has `command`, `args` and `env`, and the `http` entry has a `url`:

```json
{
  "mcpServers": {
    "company-internal": {
      "type": "stdio",
      "command": "/usr/local/bin/company-mcp-server",
      "args": ["--config", "/etc/company/mcp-config.json"],
      "env": {
        "COMPANY_API_URL": "https://internal.example.com"
      }
    },
    "github": {
      "type": "http",
      "url": "https://api.githubcopilot.com/mcp/"
    }
  }
}
```

An administrator deploys this content as `managed-mcp.json`. Keep credentials out of `env`, since every user on the machine can read them there.